**Q: I'm new to Anthropic's enterprise-search plugin. After it searches everything, do I just get a pile of hits from each app?**

No. The plugin's knowledge-synthesis skill, in the anthropics/knowledge-work-plugins repository, calls itself "the last mile of enterprise search" and aims to turn raw results into one coherent, trustworthy answer. Its example starts with four hits, from ~~chat, ~~email, ~~cloud storage and ~~project tracker, which are placeholders for connected tools. They become a short narrative saying the team chose REST over GraphQL for the API redesign, followed by a dated list:

```
Sources:
- ~~chat: #engineering thread (Jan 14)
- ~~email: "API Decision" from Sarah (Jan 15)
- ~~cloud storage: "API Design Doc v3" (updated Jan 15)
- ~~project tracker: "Finalize API approach" (completed Jan 15)
```